The root `package.json` in the Canopy build plan, a specification in Anthropic's archived riv2025-long-horizon-coding-agent-demo repository, must define workspaces. The plan marks this as important because it lets the `@canopy/shared` package resolve correctly when `frontend/` and `backend/` import it. The example given is:

```json
{
  "name": "canopy",
  "private": true,
  "workspaces": ["shared", "backend", "frontend", "infrastructure", "e2e"]
}
```

The `backend` and `frontend` packages each list `"@canopy/shared": "workspace:*"` among their dependencies.